**Q: I cover a few different industries, and the general-purpose ratios don't always seem like the natural fit. Are there multiples tied to particular sectors?**

There are. When the valuation reference of the initiating-coverage skill, in the equity-research plugin of Anthropic's anthropics/financial-services repository, explains how to pick a multiple for a trading comps analysis, it lists three sector-specific ones:

- **Banks:** P/B, meaning Price/Book.
- **Oil and gas:** EV/Production, meaning enterprise value (EV) relative to production.
- **Media:** EV/Subscriber, meaning enterprise value relative to subscribers.

These appear alongside the broader choices of EV/Revenue, EV/EBITDA and P/E (Price/Earnings).